Directly after a paused assistant turn is a position where the Claude API allows no mid-conversation tool change, whether the change writes out a full definition (by value) or points at a tool (by reference). The rest of the placement rules match across the two styles as well. A single beta header is enough for an application that mixes them: there is no need to add `mid-conversation-tool-changes-2026-07-01` when the request carries `inline-tools-2026-09-15`.